To authenticate a raw HTTP request to the Claude API from a shell, the API key has to travel in a request header. With cURL that header is added like this:

```bash
-H "x-api-key: $ANTHROPIC_API_KEY"
```

The header's name is `x-api-key`, and its value comes from an environment variable rather than being typed into each command. That variable is `ANTHROPIC_API_KEY`, defined beforehand by running `export ANTHROPIC_API_KEY="your-api-key"` with your own key between the quotes.